Anthropic's Spend Limits API gives a Claude Enterprise organization programmatic control over how much each of its members may spend. It covers three jobs: assigning a spend limit to an individual member, showing the level from which each member's limit is inherited, and reviewing or acting on requests that members make for a higher limit. Eligibility is narrow. Only Claude Enterprise organizations can call it, and an organization on Claude Platform (Claude Console) has no access to these endpoints.